**Troubleshooting: you can't create a Developer API key in the Claude Console**

*Symptom:* You need a Developer API key, the secret that authenticates requests to Claude, but you can't create the one you want on the API keys page.

*Cause 1: you hold the organization user role.* You can still create a key in a workspace where you are a Workspace Developer, Workspace Limited Developer, or Workspace Admin. Click **Create key** on the API keys page. If the dialog opens by offering other ways to connect, click **Somewhere else**. Set **Scope** to the workspace in which you hold the role.

*Cause 2: you lack a qualifying role in the target workspace.* Those same three workspace roles allow creating a personal key scoped to that workspace, or a legacy workspace key. Organization admins count as Workspace Admin everywhere. Organization developers who are members of the workspace can also create workspace-scoped personal keys.

*Cause 3: key creation is switched off.* An organization admin controls two settings on the Security page (`platform.claude.com/settings/security`). **Allow creating new API keys** applies across the organization. **Allow creating new API keys in default workspace** affects only keys whose scope is the default workspace.

*Fix when the button is unavailable:* If **Create key** is missing or disabled, or the Console tells you that you don't have permission, ask an organization admin. The admin has three remedies: changing your role, changing the key creation settings, or creating a service account key, which acts as a service account, for your workload.